After loading the main instructions of an Agent Skill on Claude Platform, Claude may issue further bash commands, and the instructions decide where those commands lead. A sentence in `SKILL.md` like `For advanced form filling, see [FORMS.md](FORMS.md).` gives Claude a file it can read next. A mention of an executable script gives it something to run through bash. Material that is accessed only on reference in this way belongs to Level 3, the bundled resources and code in the Skill's directory.